Two surprises hit the developer of a birdwatching trip planner on the first test in a cloud environment. The agent announces that it saved an itinerary file, yet her project folder holds nothing new. Its online lookups of park information also come back empty.

Both follow from where tools run in a Claude Managed Agents (beta) session. File writes, bash commands and other tool calls execute inside the sandbox, which for a cloud environment is managed by Anthropic, so the itinerary was written there. Web search and web fetch are the exceptions: they run outside the sandbox.

Running outside does not exempt them from network rules. When the environment uses `limited` networking, its `allowed_hosts` list (`allowedHosts` in Java and PHP, `AllowedHosts` in C# and Go) governs both web tools as well, and an empty list yields no pages or search results. She adds the hosts the agent needs to that list.